The listening window in the Claude Console's Connect workload wizard lasts 15 minutes. It opens after the wizard has created the issuer, service account and federation rule for Workload Identity Federation, and during it the wizard waits for a successful token exchange. Trigger an exchange from your workload inside that window to confirm that the setup for the Claude API works. If the time runs out, all three resources persist, and you can rerun the test from the federation rule's detail page.